**"Continue automatically at usage limit" (Claude Code)**

"Continue automatically at usage limit" is an option in the `/config` menu of Claude Code, Anthropic's agentic coding tool. It controls a behavior introduced in version 2.1.234: when a claude.ai usage limit resets, Claude Code continues the session automatically. The changelog for that release presents the behavior as active and names this option as the way to turn it off.